**Subagent ID headers and span attributes in Claude Code**

`x-claude-code-agent-id` and `x-claude-code-parent-agent-id` are headers carried by API requests from subagents in Claude Code, Anthropic's agentic coding tool, since version 2.1.139.

```
x-claude-code-agent-id
x-claude-code-parent-agent-id
```

That release made a parallel addition to telemetry. OTEL (OpenTelemetry) spans named `claude_code.llm_request` include two attributes, `agent_id` and `parent_agent_id`.